**How far to trust each kind of evidence about a Claude tier's cost**

Before an eval-driven search over Claude model tiers and effort levels, someone must judge whether an expensive tier could plausibly be the cheapest option at low effort. This judgment is the cost-plausibility screen. A tier that fails it leaves the search grid for an extension above it. The evidence offered is usually one of three kinds.

**A point estimate.** Someone multiplies the tier's token prices by a low-effort token profile and gets a single figure. The figure is a useful center, but it proves nothing alone. Measured projections have come out about 2× too optimistic in some cases and 2.8× too pessimistic in others, so a figure that lands above the bar does not establish that the tier cannot get under it.

**A projection with its error band.** This is what the screen actually tests. The bar is the medium-effort cost of the next tier down. If any projection within the documented band puts the candidate's low-effort cost beneath that bar, the tier stays.

**A token-economy reading.** Reports that a smarter tier finishes tasks in fewer tokens are sound as to direction. The magnitude depends on the workload's regime and on which two models are compared, and existing measurements are single draws, so a reported saving should not be applied as a multiplier. Such a reading still counts at the screen: measured or reported evidence that the tier closes the gap in this regime is enough to block removal.

Removal therefore needs overdetermined evidence, with the whole band failing to get under the bar and no token-economy evidence in the tier's favor.